`created_at`, `expires_at` and `archived_at` are the timestamp attributes on each item of the Anthropic Terraform provider's `anthropic_beta_tunnel_certificates` data source, and all three are RFC 3339 datetime strings. `created_at` records when the certificate was registered. `expires_at` gives the time it expires, or `null` if it does not expire. `archived_at` shows when it was archived, and is null if the certificate is still in the trusted set.

```hcl
data "anthropic_beta_tunnel_certificates" "example" {
  tunnel_id = "tnl_..."
}

output "expiry_times" {
  value = data.anthropic_beta_tunnel_certificates.example.items[*].expires_at
}
```